**Two services to migrate to Claude Opus 5.6: one on Claude Opus 4.6, one on Claude Opus 5. Should I strip beta headers from both?**

The cleanup is listed for the Claude Opus 4.6 service only. When Messages API requests move to Claude Opus 5.6 from Claude Opus 4.7, 4.6, 4.5 or 4.1, remove the beta headers that Claude Opus 5.6 doesn't need. Note the scope: the item targets unneeded headers, and it doesn't tell you to remove every beta header.

The migration checklist doesn't include this step for Claude Opus 4.8, Claude Opus 5, Claude Opus 5.5 or the Sonnet starting models, so it isn't among the items for your Claude Opus 5 service.